`BetaAnalyticsArtifactActivity` is the row type in the `data` array returned by the Claude API's beta Get Artifact Activity endpoint (`GET /v1/organizations/analytics/artifacts`). Alongside `data`, the response has `next_page`, which is a string or null. This example 200 response uses placeholder values to show the nine fields of a row:

```json
{
  "data": [
    {
      "artifact_type": "artifact_type",
      "artifacts_created_count": 0,
      "distinct_user_count": 0,
      "is_shared": true,
      "published_artifacts_created_count": 0,
      "product": "product",
      "rbac_group_id": "rbac_group_id",
      "rbac_group_name": "rbac_group_name",
      "user_id": "user_id"
    }
  ],
  "next_page": "next_page"
}
```